`egressProxyUrl` (Proxy server URL) and `egressProxyPacUrl` (Proxy auto-config (PAC) URL) are labeled MDM only in Claude Desktop on 3P. That label means each key can be set in just two places: an MDM (mobile device management) profile or the local configuration file. When a bootstrap server, which can return many other keys, includes either one in its response, Claude Desktop ignores it. The Admin Console offers neither key.